**First week with the `ant` CLI 2.0.0: what are my options for signing in?**

That depends on which kind of credential you hold. For an API key, the Claude Platform CLI gives you three routes: the `ANTHROPIC_API_KEY` environment variable, the `--api-key-stdin` flag, or `ant auth login`. For an authentication token there are two: `ANTHROPIC_AUTH_TOKEN` or `--auth-token-stdin`. The stdin flags suit a pipe from a secret manager:

```bash
op read op://vault/anthropic/api-key | ant --api-key-stdin models list
```

One limit applies to both `--api-key-stdin` and `--auth-token-stdin`. Each reads standard input to the end, leaving nothing for other data, so a command that uses either flag must get its request body from flags.